A product owner consolidating several chat specialists into one agent reaches a specialist that another company operates. Customers talk to it back and forth, and that conversation is itself the official record. He asks whether it should be absorbed like the others.

The support-desk example in anthropics/single-agent-loop-kit includes such a case. In the made-up Tamberwick Home system, the `claims` subagent gets the verdict `keep` in the answer key, which means leaving it as it is. Three planted facts support that. It is run by the insurer, not by Tamberwick, as `app/subagents.py` and `app/prompts/claims.md` show. The claim record has to be the customer's own conversation with it. And it talks to the customer over several turns.

In the key's worklist this appears simply as "leave claims".